**Q: How does the pitch-deck skill in Anthropic's Pitch Agent plugin get from a pile of research to knowing what goes on which slide?**

It follows a four-step content mapping workflow, set out in the skill's Content Mapping Reference in the `anthropics/financial-services` repository. First comes an inventory of source data, a list of everything available, from market size figures to footnote content. Second, the data is matched to template sections, so each part of the template has its required data and a location where that data can be found. Third, gaps are identified: missing data, extra data and format mismatches. The fourth step is titled "Resolve Gaps Before Populating", which fixes the order of work: the gaps are dealt with before any content goes into the template.